**Many cloud sessions for one body of work**

When a single body of work on your repositories calls for many Claude Code cloud sessions, you don't have to start and follow each one yourself. Claude can launch them, coordinate them as they run in parallel on cloud infrastructure, and report back, all from a single conversation. The Claude Code feature that provides this coordinating conversation is called a project.